`max_items` is an optional Number argument of the `anthropic_beta_organization_webhooks` data source, which lists webhook endpoints in the Anthropic Terraform provider. It sets the maximum number of items to fetch. If the argument is unset, or if it is set to 0, all items are fetched, so 0 means no limit rather than an empty result. This line inside the data source's block fetches at most five endpoints:

```hcl
max_items = 5
```